On the order of $30,000 per patient is one estimate of what reaching a chronic illness diagnosis costs in the U.S., a process described as often slow and expensive. The number comes from the own figures of Juno, a company whose AI health assistant for chronic illness runs its voice and text agents on Claude, and it is cited in Anthropic's customer case study.